Using a feature and providing it to customers are handled by separate instructions on Amazon Bedrock. A business adopting the Enterprise Frontier Safeguards (EFS) beta for its own use stays with the standard Bedrock setup page, which leads to AWS's guide. A business whose customers will be the ones receiving EFS from it leaves that page and works from "Offer Enterprise Frontier Safeguards on Amazon Bedrock."